**Which tools does Vercel's v0 MCP server expose?**

Eight, according to the Claude marketplace listing for v0 MCP, Vercel's official MCP server for its AI app builder:

- `createChat`
- `getChat`
- `getPreview`
- `import-claude-design-from-url`
- `listChats`
- `listMessages`
- `resolveTask`
- `sendChatMessage`

Seven of the names are written in camelCase, while `import-claude-design-from-url` is lowercase with hyphens. The listing gives the tool names without individual descriptions. Its overall summary says that the server lets you import designs, start and manage chats, send prompts, and get live previews of generated apps. Five of the eight names refer to chats or messages: `createChat`, `getChat`, `listChats`, `listMessages` and `sendChatMessage`.